**Q: Where does payroll-prep keep the details, like anomaly thresholds and journal entry structure? They can't all be in SKILL.md.**

They aren't. The payroll-prep skill in Anthropic's small-business plugin lists five reference files:

- `reference/timesheet_intake.md` covers the Gusto pull, spreadsheet upload, and roster and period setup.
- `reference/anomaly_rules.md` holds every check, its threshold and how it is worded.
- `reference/run_sheet_format.md` describes the run sheet layout and the totals block.
- `reference/books_sync.md` covers journal entry structure and job-cost allocation.
- `reference/gotchas.md` collects the mistakes that shortchange a person or double-pay a period.

The anomaly thresholds are therefore in `reference/anomaly_rules.md`, and the journal entry structure is in `reference/books_sync.md`.